Beatriz often opens Claude Code, decides she has nothing to ask yet, glances at her other sessions and quits. She used to notice that the blank session lingered for several minutes afterward, and she wondered whether she needed to hunt it down.

The screen she reaches by pressing `←` is agent view, and its quitting behavior was adjusted in Claude Code 2.1.326, released November 16, 2026. After pressing `←` in an empty conversation, quitting with Ctrl+C twice, Ctrl+D twice or `/exit` ended that session, instead of leaving it running for 5 minutes. The condition matters: the change described a conversation that was empty when `←` was pressed. On 2.1.326, Beatriz can use any of those three ways to quit and the unused session ends with it, so no extra cleanup is needed.